A 5-year agreement term with 7 years of survival is longer than standard for an NDA but still within market range, so it calls for counsel review. The same holds for one absent standard carveout (an exclusion from confidentiality) that is easy to add, a residuals clause confined to unaided memory, or a confidentiality definition that is broader than preferred without being unreasonable. Provided the agreement is not fundamentally problematic, any one of these earns a YELLOW rating from the triage-nda skill in Anthropic's legal plugin.